When a plugin's hook works in tasks and chats of Claude Desktop on 3P but never in Code sessions, check how the plugin was delivered. That pattern is the expected behavior for the `org-plugins/` directory. To cover Code sessions as well, an administrator can deliver the plugin through one of their own marketplaces, on Claude Desktop 1.32352.0 or later. User-uploaded plugins also reach all three session types. For chats, any hook depends on having at least version 1.52386.0.